**The 10-minute wait for Google Cloud Storage in EFS**

The Google Cloud Storage setup for a customer's bucket in Enterprise Frontier Safeguards (EFS) on Claude Platform includes a 10-minute wait. It begins after the customer confirms that they ran the setup, and it gives the grants time to take effect. The wait applies to both methods: before clicking **Test setup** in the Claude Console, and before activating the customer's bucket through the Admin API.